**Comparing the three tiers of the Month-End Closer managed agent**

The Month-End Closer managed-agent template in Anthropic's anthropics/financial-services repository on GitHub classifies supporting invoices and vendor statements as untrusted. It handles them through three-tier isolation, splitting its work among `ledger-reader`, `rollforward` / Orchestrator and `poster`. The tiers differ in whether they see untrusted documents, which tools they hold and which connectors they reach.

| Tier | Untrusted documents | Tools | Connectors |
|---|---|---|---|
| `ledger-reader` | Yes | `Read`, `Grep` only | None |
| `rollforward` / Orchestrator | No | `Read`, `Grep`, `Glob`, `Agent` | internal-gl (read-only) |
| `poster` | No | `Read`, `Write`, `Edit` | None |

**Exposure.** `ledger-reader` is the single tier that opens invoices and vendor statements. The other two tiers do not touch them.

**Tools.** All three tiers can `Read`. `ledger-reader` adds nothing beyond `Grep`, giving it the smallest toolset. The `rollforward` / Orchestrator tier is alone in holding `Glob` and `Agent`. `poster` is the Write-holder, the one tier equipped with `Write` and `Edit`.

**Connectors.** Only `rollforward` / Orchestrator has one, internal-gl, and its access is read-only. Neither `ledger-reader` nor `poster` has a connector.

Read across the rows, three capabilities sit in three separate places: contact with untrusted documents in `ledger-reader`, the internal-gl connection in `rollforward` / Orchestrator, and the ability to write files in `poster`. No tier of the Month-End Closer holds two of them.